BlueFlame AI, a Claude Platform customer that serves lean investment teams, sees AI as key to leveling the playing field in investment analysis. Its CTO, Ed Chu, offered a forecast in Anthropic's case study: "As teams get more comfortable with the technology and it improves, we see AI playing a bigger role in the investment decision process itself."